**Briefing: privacy masking in the Zoom plugin's cobrowse-sdk skill**

Anthropic's GitHub repository `anthropics/knowledge-work-plugins` includes a partner-built Zoom plugin in the directory `partner-built/zoom-plugin`. Its README describes it as a Claude plugin for planning, building, and debugging Zoom integrations. According to the README, the plugin helps choose the right Zoom surface, shape implementations, debug failures, and route into the right Zoom references, without making the user read the whole doc tree first.

The plugin's skills are kept under its `skills/` folder, and one of them is `cobrowse-sdk`. Among that skill's examples is a short file titled "Privacy Masking", found at this path:

```
partner-built/zoom-plugin/skills/cobrowse-sdk/examples/privacy-masking.md
```

The example gives a single instruction: "Configure masking selectors for sensitive customer fields so agents cannot view protected values." Three parts of that sentence matter. The thing to configure is a set of masking selectors, the settings that pick out what gets masked. Those selectors are aimed at customer fields that are sensitive. The intended result is that the protected values in those fields cannot be viewed by agents.

No selector syntax or code sample appears in the privacy masking example itself. After its one instruction, the file directs the reader to two references, labelled "Features (official)" and "Get Started". A short file that hands off to further references fits the plugin's stated aim of routing users to the right Zoom material.